# Code review: additions to a project's Claude Code settings

A pull request adds six keys to `.claude/settings.json`, the project settings file for Claude Code. The keys it touches are these:

```text
includeGitInstructions
includeCoAuthoredBy
keybindingFlavor
permissions.denyInsteadOfPrompting
modelPicker
leftArrowOpensAgents
```

**`includeGitInstructions`: approved.** The goal is to take the built-in commit and PR instructions out of Claude's context. This key does that, and a project file is a valid place for it.

**`includeCoAuthoredBy`: replace it.** The key is deprecated. Hiding or changing commit and PR attribution is now the job of `attribution`.

**`keybindingFlavor`: delete it.** It is deprecated and does nothing. Word-editing shortcuts always follow readline conventions, whatever the file says.

**`permissions.denyInsteadOfPrompting`: wrong file.** The intent makes sense, because the key denies tool calls that would sit waiting on a permission prompt and lets a session nobody is watching carry on. It is accepted only in user settings (`~/.claude/settings.json`) or in managed settings deployed by the organization, so it cannot ship with the repository.

**`modelPicker`: wrong file as well.** Choosing which models the `/model` picker lists, with a custom order and custom labels, has the same user-or-managed limit. For a team-wide list, ask the administrators to deploy it.

**`leftArrowOpensAgents`: not a settings.json key.** It can turn off the `←` shortcut that sends the session to the background and opens agent view, but Claude Code keeps it in the global config file, `~/.claude.json`. Anyone bothered by the shortcut should change it there.

**Verdict:** changes requested. Keep the first key, swap the second for `attribution`, and remove the other four from this file.